`anthropic-ratelimit-tokens-remaining`, `anthropic-ratelimit-input-tokens-remaining` and `anthropic-ratelimit-output-tokens-remaining` report how many tokens, input tokens or output tokens are left before the Claude API starts rate limiting. All three values are rounded to the nearest thousand, which makes them approximations and not exact balances. The matching header for calls is `anthropic-ratelimit-requests-remaining`, and it states how many requests remain before being rate limited.